**Q: `kubectl -n mcp-tunnel get secrets` lists names I don't recognize. What does each hold in a Helm install of the MCP tunnel stack for Claude Enterprise?**

Five names are standard. `mcp-tunnel` holds the certificate authority (CA) and server certificate that setup stored. `tunnel-connect` holds the connect token, and `tunnel-setup` holds the setup token. If you brought your own, `tunnel-ca` holds your CA and `tunnel-tls` holds your server certificate.

Unfamiliar names can have a simple cause: a Secret's name changes when you replace a connect token or your own CA. When cleaning up after a compromise, rely on the output of that command. Find the `mcp-tunnel` Secret and each one that you created for a token, a CA or a certificate. An install with another install name uses it in place of `mcp-tunnel`.